Grace teaches a programming course and built an agent that shows students an approve-or-reject dialog while Claude plans a change. Some shell commands never produce the dialog, and she wants students to decide on them.

In the Claude Agent SDK's `plan` mode, review by auto mode's classifier is on by default. When auto mode is available, the classifier model can approve or refuse calls without her `canUseTool` callback, which drives the dialog. To turn the review off, Grace sets `useAutoModeDuringPlan` to `false` in either of two places: the `settings` option that she passes to `query()`, or her user settings.

From February 16, 2027, on Claude Code v2.1.348 or later, the review can also be off in sessions such as those on a cloud provider. Read-only commands such as `ls` skip the callback in either state.